The Lex team initially focused on improving the user interface for writers, addressing pain points like cumbersome track changes. According to Anthropic's case study of the writing platform, the team soon realized that generative AI had the potential to enhance the writing process itself, offering benefits like instant feedback, idea generation and personalized learning.